**Q: What does the Kubernetes option in Anthropic's Agent SDK hosting cookbook actually set up?**

Tier 3 of the Claude Agent SDK hosting cookbook, found at `claude_agent_sdk/hosting/kubernetes` in the anthropics/claude-cookbooks GitHub repository, runs the cookbook's research agent on a Kubernetes cluster with a pod-per-session design. Every conversation session gets its own isolated pod, so session A and session B run in separate agent pods. Network-level controls then restrict those pods so that they can only reach the Anthropic API. The other two tiers in the hosting cookbook deploy the same agent with local Docker and with Modal.